# Why does my progress watcher hang after creating a Managed Agents session?

**What you see.** A Python service creates a Claude Managed Agents session, then waits for its status to change from `idle` to `running` before it shows "work started". The agent is doing the job, yet the wait never ends. The create call looks like this, where `client` is the Python SDK client and Managed Agents sits under its `beta` namespace:

```python
session = client.beta.sessions.create(
    agent=AGENT_ID,
    environment_id=ENVIRONMENT_ID,
    initial_events=[
        {"type": "user.message", "content": [{"type": "text", "text": "Review the auth module."}]},
    ],
)
```

**Cause.** `initial_events` is a list of events delivered as part of session creation. When the list has at least one entry, the agent loop begins during that same call and the session comes into existence already `running`. It has not been `idle` beforehand, so the transition that the watcher expects at startup does not occur.

The watcher's assumption fits the other way of creating a session. With `initial_events` left out, or passed as `[]` (which counts as leaving it out), the session is registered as `idle`, no work begins, and its sandbox is provisioned only when the session first needs one.

**Fix.** Read the `status` field from the object that the create call returns:

```python
work_started = session.status == "running"
```

**A related surprise.** If the watcher also searches the create response for the message it sent, it finds nothing, because seeded events are not echoed there. Their server-assigned IDs come from a separate listing call:

```python
events = client.beta.sessions.events.list(session.id)
```